**Q: Theme examples reacts to a word in the chat, so it must read something. My understanding is that it only watches Claude's side and nothing leaves my machine. Correct?**

That matches what the plugin's README states. According to it, Anthropic's Theme examples plugin, which paints scenes behind the Claude Code desktop window, sends nothing anywhere. It looks at what Claude says for one word, "merged", which triggers its fireworks show, and it keeps none of that text. At the start of each turn it checks the chosen theme and reads no text of your prompt. From your environment it reads a single variable, the desktop app's id for the session, which it uses to tell sessions apart.